The Claude marketplace listing for the Adaption plugin gives example prompts that show how to use it. Among them are "List my Adaption datasets", "Import this Hugging Face dataset and adapt it for fine-tuning" and "Start fine-tuning on my adapted dataset and pick a suitable base model". They cover viewing datasets, preparing data and starting training.